**Writing a pre-flight check for Claude Sonnet 5.6 requests in Python**

A small function can catch some invalid Messages API requests before they reach Claude Sonnet 5.6. This one inspects the keyword arguments meant for `client.messages.create`:

```python
def problems(request):
    found = [k for k in ("temperature", "top_p", "top_k") if k in request]
    if request["messages"][-1]["role"] == "assistant":
        found.append("prefill")
    return found
```

The first line looks for the three sampling parameters, all of which must be omitted. The second check flags a possible prefill, an assistant turn written by the caller and placed last. The `messages` array (`Messages` in C# and Go) must not end that way. Either violation can return a 400 error.

Two other rules can also cause a 400 error, and this function doesn't cover them:

- **Tool choice:** Only `auto` and `none` are allowed. Calls that use `any` or `tool` need an alternative to forced tool use.
- **Earlier turns:** When thinking blocks are sent back, everything before them must stay unchanged. One request alone can't show an edit, so review any code that rewrites history.

A valid request makes a good passing test case. It has no `thinking` field, which Claude Sonnet 5.6 permits:

```python
request = {
    "model": "claude-sonnet-5-6",
    "max_tokens": 4096,
    "messages": [{"role": "user", "content": "..."}],
    "output_config": {"effort": "medium"},
}
assert problems(request) == []

response = anthropic.Anthropic().messages.create(**request)
print(response.stop_reason)
for block in response.content:
    if block.type == "text":
        print(block.text)
```

The loop selects text blocks by their `type`, and `response.stop_reason` reports why generation ended.